**Download directory and `download_failed`: the developer's jobs**

The download directory of the browser toolset (beta, Anthropic Python and TypeScript SDKs) is something you create yourself. Give it mode `0700` and mount it with `noexec,nosuid,nodev`. Failed downloads need care too. Your driver, the code that operates the browser for Claude, reports them with a `download_failed` state change, and its `error` field should hold a fixed phrase. Don't copy an exception's text into `error`, because that text can include the file's path or the URL.